The `POST /api/v2/shipments` route in the sample TypeScript REST API of Anthropic's Code Modernization Playbook handles real-time shipment creation. Authentication, schema validation and rate-limiting middleware run first. The handler returns HTTP 201 with the shipment's id, status and `_links`, broadcasts a creation event on an event bus for real-time notifications, and catches errors in a try/catch block.

```typescript
this.router.post('/api/v2/shipments',
  this.authenticate,
  this.validateRequest(ShipmentSchema),
  this.rateLimit,
  async (req: Request, res: Response) => {
    try {
      const shipment = await this.createShipment(req.body, req.partner);

      res.status(201).json({
        id: shipment.id,
        status: 'CREATED',
        trackingUrl: `https://track.logistics.com/${shipment.id}`,
        _links: {
          self: `/api/v2/shipments/${shipment.id}`,
          events: `/api/v2/shipments/${shipment.id}/events`
        }
      });

      // Real-time notifications
      this.eventBus.broadcast(shipment.id, {
        type: 'SHIPMENT_CREATED',
        timestamp: new Date().toISOString(),
        data: shipment
      });
    } catch (error) {
      this.handleError(error, res);
    }
  }
);
```